The architecture sketch for a ship's-log summarizer shows a single arrow from "captain's notes" to "Claude." That was enough until the developer needed to examine precisely what the model takes in and puts out, and found that characters were not the unit involved.

A step is missing from the sketch. When Claude is given text to evaluate, the series of characters is first encoded into a series of tokens, and the model processes those. Tokens are the smallest individual units of a language model. They are typically hidden when working at the "text" level and become relevant when examining exact inputs and outputs.

To size a log entry exactly, the developer uses token counting with the planned model. The choice matters: Claude 4.7 and later models and Claude Mythos Preview produce approximately 30 percent more tokens for the same text than earlier models.